**Q: I thought the stamps in `/pdf-viewer:annotate` were limited to a fixed set like APPROVED and DRAFT. Is that so? And can I place a logo?**

The stamps aren't limited to a fixed set. In `/pdf-viewer:annotate`, a command of the PDF Viewer plugin in Anthropic's anthropics/knowledge-work-plugins repository, a stamp can carry any label. APPROVED, DRAFT, CONFIDENTIAL and REVIEWED are the labels that the command names as examples. A logo is possible too, as an image annotation: images can be signatures, initials or logos. For image annotations the command points to another command in the same plugin, `/pdf-viewer:sign`, which the plugin describes as placing a signature or initials image on the page.